**Q: We use Claude through a Claude Console organization. I figured Security posture in the Compliance API works there as well, but I see no events and get a 404. What did I misconfigure?**

Those results are expected for your organization type. Security posture, the page in claude.ai Organization settings that compares Claude settings with Anthropic's recommended security controls, exposes data through the Compliance API for Claude Enterprise organizations. For a Claude Console organization, the Activity Feed records no Security posture activities and the Security posture results endpoint returns 404. The same is true of an organization on any plan other than Claude Enterprise.

Being on Enterprise is one of three conditions. Security posture must also be available to the organization, and its parent organization must have the Compliance API enabled.